An application built on the Python Agent SDK that needs two plugins writes them as two dicts inside a Python list. One plugin directory can be given by a relative path such as `./my-plugin` while another is given by an absolute path, and both carry `"type": "local"` because only local plugins are currently supported.

```python
plugins = [{"type": "local", "path": "./my-plugin"}, {"type": "local", "path": "/absolute/path/to/plugin"}]
```

Each item in that list follows the `SdkPluginConfig` TypedDict.